**I want to test my Claude prompt properly instead of eyeballing the outputs. Where do I even begin?**

Begin with two things: a clear goal for the prompt, and test data to run through it. A prompt evaluation workflow is a repeatable process for checking how well a prompt performs, and the Claude Academy course "Claude with Amazon Bedrock" builds one in that order. The goal states what a good response looks like. In the course's example, the prompt must return AWS-specific Python code, a JSON configuration, or a regular expression, with no extra explanation or formatting. The test data is a set of example inputs that are each combined with the prompt and sent to Claude. Running the evaluation and measuring performance come after those two pieces exist.